Marek writes a grant-research assistant that reads funders' web pages. His team has pinned one version of the page-reading tool, and he wants to cap how much page text enters the context and to force fresh copies of pages.

His pinned version is `web_fetch_20260209`, a web fetch tool in the beta Messages API. Its optional fields are `allowed_callers`, `allowed_domains`, `blocked_domains`, `cache_control`, `citations`, `defer_loading`, `max_content_tokens`, `max_uses`, `strict` and `url_sources`. The first goal is covered: `max_content_tokens` limits the tokens that web page text uses, though the limit is approximate and does not apply to binary content such as PDFs.

```json
{"type": "web_fetch_20260209", "name": "web_fetch", "max_content_tokens": 8000}
```

The second goal needs another version, because `web_fetch_20260209` has neither `use_cache` nor `response_inclusion`. Marek would switch to `web_fetch_20260309` or `web_fetch_20260318` for `use_cache`.